**Q: Typing the whole `@marketplace` suffix gets old. Can I update a Claude Code plugin with just its short name?**

Yes, in most cases. `claude plugin update` accepts a bare plugin name and looks for a match among the plugins you have installed:

```bash
claude plugin update formatter
```

The exception is a name collision. If you have installed plugins from different marketplaces that share the name, Claude Code refuses the update. It prints the qualified commands, in the form `plugin-name@marketplace-name`, so you can run the one you meant:

```bash
claude plugin update formatter@my-marketplace
```